Computer use gives Claude control of a full desktop on Claude Platform. Claude receives screenshots and responds with mouse and keyboard actions, so any application a human can operate is within its reach, and the tool subsumes most other tools. It is meant for tasks needing arbitrary GUI (graphical user interface) interaction that more specific tools can't reach. Three such cases are legacy software with no API, steps requiring visual verification, and workflows that cross several desktop apps.